**Lab exercise: have a Managed Agents session describe a dataset, in PHP**

This exercise assumes PHP SDK 1.0.0 or later (earlier versions need a `type:` argument on most `::with()` calls), plus an existing Claude Managed Agents `$agent` and `$environment`.

Step 1 uploads the data. `FileParam::fromResource` wraps an open file handle with its content type, and the upload returns an object whose `id` identifies the file. Step 2 creates a session through `$client->beta` and lists the file as a resource, so that it is mounted at the chosen path.

```php
use Anthropic\Beta\Sessions\BetaManagedAgentsFileResourceParams;
use Anthropic\Core\FileParam;

$csvPath = 'data.csv';
$file = $client->files->upload(
    file: FileParam::fromResource(fopen($csvPath, 'r'), contentType: 'text/csv'),
);
$session = $client->beta->sessions->create(
    agent: $agent->id,
    environmentID: $environment->id,
    asyncTools: ['type' => 'enabled'],
    resources: [
        BetaManagedAgentsFileResourceParams::with(fileID: $file->id, mountPath: '/data.csv'),
    ],
);
```

Step 3 opens the event stream before sending the request, since the stream delivers only later events. It needs a streaming Guzzle transporter.

```php
$stream = $client->beta->sessions->events->streamStream(
    $session->id,
    requestOptions: ['transporter' => new GuzzleHttp\Client(['stream' => true])],
);
$client->beta->sessions->events->send($session->id, events: [[
    'type' => 'user.message',
    'content' => [['type' => 'text', 'text' => 'Describe the columns in /data.csv']],
]]);
```

Step 4 is yours. Loop over `$stream` and meet these requirements:

1. For each `agent.message` event, go through `$event->content` and print `$block->text` only where `$block->type === 'text'`.
2. Leave the loop on `session.status_idle` only when `$event->stopReason->type !== 'requires_action'`. That stop reason signals that the session needs something from you, so continue streaming and answer each paused tool call at the event that raised it.
3. Also leave on `session.status_terminated`.
4. Call `$stream->close()` after the loop.